**Case study: an agent with two memory stores and a reference folder**

An operator runs `EnvironmentWorker` from the TypeScript SDK to serve a self-hosted environment in Claude Managed Agents (beta, header `managed-agents-2026-04-01`; Claude API and Claude Platform on AWS). The working directory is `/workspace`. Each session has two memory stores attached, which the worker copies locally under `/mnt/memory/<store>/`. The store `style-guide` is attached with `access: "read_only"`, and the store `project-notes` is not.

Both directories lie outside `/workspace`, so the operator looks at `AgentToolContext`, the execution context for tool calls. It sets the working directory and path policy and can also download the session's skills. Two options shape the policy:

- `allowedRoots` names directories that `read`, `write`, `edit`, `glob` and `grep` can reach in addition to the working directory.
- `readOnlyRoots` names directories under which `write` and `edit` refuse paths.

For the memory stores, no configuration is needed. `EnvironmentWorker` puts both store directories into `allowedRoots` on its own. Because `style-guide` is attached read-only, the worker also puts its directory into `readOnlyRoots`. An `edit` call on a path in the `style-guide` directory is therefore refused, while `grep` can search there.

The host also holds manuals in `/srv/manuals`. That folder is neither the working directory nor a memory store, so the file tools reach it only if it is listed in `allowedRoots`. Listing it in `readOnlyRoots` as well makes `write` and `edit` refuse it.

None of this limits `bash`. The confinement is a guardrail for the file tools only and not a sandbox, so these two lists do not stop a shell command from touching either directory.